Marta inherited her game studio's observability setup when a teammate changed jobs. The company's traces are delivered with request headers that he registered, and she hopes to recover what he put in them by reading the configuration back.

She can recover the names only. The `anthropic_beta_telemetry_destination` data source in the Anthropic Terraform provider (public beta) reads an OpenTelemetry destination, and its `header_names` attribute is a list of strings with the names of the registered request headers. Header values are write-only and are never returned, so no attribute holds them.

```hcl
data "anthropic_beta_telemetry_destination" "studio" {
  destination_id = "tdst_..."
}

output "headers" {
  value = data.anthropic_beta_telemetry_destination.studio.header_names
}
```

The output tells Marta which headers accompany each delivery. The values have to come from somewhere other than this lookup.